During a live demo, a trivia-night question writer registers a pub chain, fires off a prompt for it straight away, and gets `storage_not_approved` on the projector.

That error belongs to Enterprise Frontier Safeguards (EFS), the beta feature that stores retained prompts and responses in a platform's own bucket on Claude Models on Google Cloud (Google managed). It calls for checking that the request names an active user profile, the record that identifies an end customer. So the developer confirms that the pub chain's `uprof_` ID is in the `anthropic-user-profile-id` header and that the profile's `programs.efs.status` reads `active`.

Timing is the other thing to consider. A freshly created profile can need a minute or more to reach Google Cloud, so a request sent moments after creation may come too soon even when both checks pass.